**Q: I've never done this before. What do I actually type to save a copy of someone's Claude Office add-in data to a folder?**

Use the export script from the `claude-for-msft-365-install` plugin and give it an output folder. On macOS the example command is:

```bash
(umask 077; ./scripts/export-addin-data.sh --out ~/claude-export)
```

On Windows, in PowerShell, it is:

```powershell
.\scripts\export-addin-data.ps1 -Out "$env:USERPROFILE\claude-export"
```

The flag differs by platform: `--out` for the shell script and `-Out` for the PowerShell one. The macOS example sets `umask 077` because the scripts set no permissions themselves, and a new folder directly in a home folder is by default readable by every local account on that Mac. The export holds credentials, so treat it as a secret.